The cold-start-interview skill of Anthropic's ip-legal plugin (claude-for-legal repository) tells Claude to "Branch hard," which means dropping every setup question that doesn't apply to the IP areas a user works in. The skill states its reasoning directly: "A well-scoped 3-minute interview with the right fields filled in is worth more than a 15-minute interview with seven placeholders the user skipped because they don't apply."